**Q: Passing an executor to every `subscribe()` call on my Claude streams is getting repetitive. Is there a client-wide setting in the Java SDK?**

Use `streamHandlerExecutor` when you build the client. In the Anthropic Java SDK it sets the executor for async streaming globally on that client, in place of the default cached thread pool:

```java
import com.anthropic.client.AnthropicClient;
import com.anthropic.client.okhttp.AnthropicOkHttpClient;
import java.util.concurrent.Executors;

AnthropicClient client = AnthropicOkHttpClient.builder()
    .fromEnv()
    .streamHandlerExecutor(Executors.newFixedThreadPool(4))
    .build();
```

An async stream occupies one of these threads until it ends. For that reason, avoid giving the same bounded executor to `completionExecutor`, the separate setting for the executor that starts async requests and processes their responses. A few streams could use up every thread and delay the other async calls.